**Expected output of the benchmark exercise in Claude**

A table with five items, every one labeled pass or fail, and no questions from Claude beforehand: that is the result a learner should see in the benchmark exercise of the Claude Academy course AI Fluency for Scientists (beta). The items come from the five-task benchmark that the learner builds in the course. To get the table, the learner opens a new chat and sends this prompt:

```
Run my benchmark.
```